One piece of client code can resume both kinds of approval pause in Claude Managed Agents. Whether a call is held because its tool uses `always_ask` or because the server paused it under `auto`, the reply is a `user.tool_confirmation` event, and the pause lasts until it is sent. The signal to watch for is `session.status_idle` carrying `stop_reason.type: requires_action`. With async tools that signal might not arrive, and the wait affects just the call needing confirmation.

```json
{ "type": "user.tool_confirmation", "tool_use_id": "sevt_def456", "result": "deny", "deny_message": "Read .env.example instead" }
```